Every Monday, an operations coordinator at a design agency wants to see who has lately asked for more spending room, with the newest asks at the top. The List Spend Limit Increase Requests endpoint, part of the Claude API's beta organization endpoints, returns that view:

```
GET /v1/organizations/spend_limit_increase_requests
```

It lists the organization's spend limit increase requests, most recent first. Because the endpoint already orders results by recency, the coordinator's weekly script can read from the start of the list to find the latest requests. The path takes no request ID. To look at one request by itself, the script would call the same path with `/{spend_limit_increase_request_id}` appended.